**Security review asked whether IP allowlisting makes our Claude keys expire eventually. Does it?**

It doesn't. IP allowlisting, currently in beta, controls where a key works and has no effect on how long it works.

For a Claude Platform organization, add one of two measures. Either set a short key expiration, or move to Workload Identity Federation, which replaces keys with short-lived tokens. Doing so is safer than relying on the allowlist alone.

Tell your reviewers about the Claude Enterprise case too if it applies to you: in a Claude Enterprise organization, an Enterprise Admin API key doesn't expire.